**Check limits before shifting production traffic off Claude Fable 5**

The rate limit that Claude Fable 5 shares with Claude Fable 5.1 stops being the relevant one once an application upgrades to Claude Fable 5.2, because that model is limited separately. A team should therefore look up its rate limits first and move production traffic afterward. The switch of model is a single value in the Messages API request, where `claude-fable-5` gives way to the name shown in this Python line:

```python
model = "claude-fable-5-2"
```